Opting a Claude Message Batch (a set of asynchronously processed Messages API requests) into a beta feature is done at the batch level in Go. The beta names are listed in a slice on the struct that creates the batch through `client.Beta.Messages.Batches`. The sample enables a 300,000 `max_tokens` cap, available on supported models but not on Claude Opus 5.6 or Claude Sonnet 5.6:

```go
anthropic.BetaMessageBatchNewParams{
    Betas: []anthropic.AnthropicBeta{"output-300k-2026-03-24"},
}
```

In the Go SDK, this `[]anthropic.AnthropicBeta` slice is the `Betas` field of `BetaMessageBatchNewParams`.